Structure, clarity, and usability of generated outputs are graded alongside correctness in the internal model testing at the finance AI company Rogo. The framework looks past raw financial intelligence and stresses artifact creation, which Head of Product Strib Walker called central to how financial work is actually consumed. Each model is tested on core financial workflows, and tasks are routed dynamically to whichever systems do a given job best, an approach Walker summed up by calling Rogo "a model-agnostic business."